Administrators of third-party (3P) Claude Desktop deployments did not have to rename configuration keys after the 2026-12-15 release, even though some setting labels looked different. Version 19.28495.1 left the key names alone and changed what some settings were called in the Admin Console, the Setup window, and the app. The new wording referred to tasks, as in Task retention period and Allow tasks.